**Q: My understanding is that the Microsoft Dataverse plugin is just an MCP server with a new label. Correct?**

No, the MCP server is only one part of it. The Microsoft Dataverse plugin, available for coding agents in the Claude plugin marketplace, draws on four tools: the official Dataverse MCP server, the Dataverse CLI, the Python SDK, and the PAC CLI. Two of those are command-line interfaces and one is a software development kit, so three of the four components are something other than MCP. The listing says the agent picks among these four tools automatically for each task.